`wag` is the vault credential type for workload authorization grants on a self-hosted Claude Managed Agents server. It relies on `agent_identity.wag.authorization_servers`, a list of the OAuth authorization servers that the server asks for an agent's access token. The list has no environment variable and is set only in the settings file. With the list absent, the server accepts no new `wag` credential, and calls under a stored one fail. Grants additionally require the agent identity settings and entries in `mcp.allowed_hostnames`.